The noise bar, in an eval-driven cost search over Claude model tiers and effort levels, is the measured run-to-run variation in score, and it determines when a pass needs repeating. A measured frontier-hard eval illustrates its use. The entry cell (the highest cost-plausible new-generation tier at low effort) fell below the pre-registered quality floor. The same tier at medium effort passed, one point above the floor. One point lay inside the noise bar, so that cell was owed a second run before becoming the incumbent, the passing configuration whose cost other cells must beat.